**Q: Which kinds of tools can the Enterprise Search plugin look through?**

Anthropic's Enterprise Search plugin, from the knowledge-work-plugins repository, lists seven kinds of source, and you can connect them in any combination:

- **Chat:** messages, threads, channels and DMs
- **Email:** emails, attachments and conversations
- **Cloud storage:** docs, sheets, slides and PDFs
- **Wiki or knowledge base:** internal documentation and runbooks
- **Project management:** tasks, issues, epics and milestones
- **CRM:** accounts, contacts and opportunities
- **Ticketing:** support tickets and customer issues

You don't need all seven to use the plugin, but its README says that answers become more complete as you connect more of them.